**`axt.anthropic.com/<organization UUID>`: the string to compare a checkpoint against**

`axt.anthropic.com/<organization UUID>` is the origin of an organization's Access Transparency transparency log (beta, Compliance API), and it is the first line of every signed checkpoint. That line, being inside the signed body, binds the checkpoint to one organization. Build the expected string yourself from your organization UUID and compare. Do not use the `origin` field of the `GET /keys` response, which is informational. The signature answers a different question: when valid and made by a key in Anthropic's published key fingerprints, it proves the checkpoint came from Anthropic's transparency log service.